Felix Weinberger of Anthropic (GitHub @felixweinberger) is the Lead of the MCP SDK Working Group, the Model Context Protocol group that coordinates the official SDKs. The term is ongoing. WG Leads decide two things autonomously: meeting logistics and scheduling, and the prioritization of proposals within the working group. Expanding the group's scope is not among them, since scope expansion requires Core Maintainer approval.